The controller at a catering company wants one line per cost code, while the events director wants one line per claude.ai project. The developer has been building both views by summing rows in a spreadsheet macro.

The Usage and Cost Analytics API produces either view directly. Grouping by project and by project tag, a key-and-value label on a project, is in beta for Claude Enterprise organizations with access to project tags. In the Python SDK, only `group_by` changes:

```python
# Project and code together
group_by=["claude_project_id", "tags.claude_project[cost_code]"]

# Controller: a total for each tag value
group_by=["tags.claude_project[cost_code]"]

# Events director: a total for each project
group_by=["claude_project_id"]
```

`cost_code` stands for the organization's own tag key, and `claude_project` stays as written. When someone asks about a single project or a single code, the request takes a project or project tag filter instead.